Evals are Anthropic's recommended tool for tuning how many messages an always-on agent sends to its user. The guide "Building always-on agents" describes the tradeoff: an agent that sends too many becomes noisy, while one that doesn't send enough misses things the user needs to know. In practice, the guide says, "it's better for the agent to start quiet and then earn more of the user's attention over time."